**Q: Our stack is on Google Cloud. Will the faster speed option be there if we pick Claude Opus 5.6?**

Yes, on two offerings. Fast mode, which a request asks for with `speed: "fast"`, is available for Claude Opus 5.6 on Claude Models on Google Cloud (Anthropic managed) and on Claude Models on Google Cloud (Google managed).

If part of your traffic runs somewhere else, check fast mode availability for it before you change the model ID. A Claude Opus 5.6 request that sends `speed: "fast"` where fast mode isn't available returns an error, so a setting that succeeds on those Google Cloud offerings can fail in another environment.